`max_concurrent_calls` on `EnvironmentWorker` (TypeScript: `maxConcurrentCalls`; Go: `MaxConcurrentCalls`) limits simultaneous tool calls in a self-hosted Claude Managed Agents session (beta), but a value above 1 does not parallelize everything. The calls belonging to one session thread still run one at a time. Sessions with async tools are the exception. In those sessions, only calls to the same built-in tool are run one at a time, and `write` and `edit` are counted as a single tool for this rule.